# Troubleshooting: an expected review notice is not in the list

**Applies to:** List Review Notices, `GET /v1/compliance/review/notices`, in the Claude API's beta Compliance API. The endpoint lists the notices that Anthropic sent to the organizations within the API key's reach. An Admin API key with the `read:compliance_review_cases` scope can call it.

**Symptom:** The `data` array is empty or lacks a notice that you expected.

**The key cannot read one of the notice's cases.** Every notice names its review cases in `case_ids`. The endpoint returns the notice only if the key can read all of them, so one unreadable case out of three hides the whole notice.

**The `case_id` filter names an unreadable case.** Filtering by a case (`rvc_...`) that the key can't read returns an empty list. An empty result therefore does not prove that the case has no notices.

**The notice is about the whole organization.** Such a notice has an empty `case_ids` array. Because `case_id` returns only notices whose `case_ids` include the given case, organization-wide notices never match it. Remove the filter to look for them.

**The notice is on a later page.** Results come newest first by default, 20 to a page unless `limit` (1 to 100) says otherwise. If `next_page` is not null, more notices remain. Send that value as the `page` query parameter and continue until `next_page` is null.

**The filters changed between pages.** A cursor is opaque and works only with the filters and sort order of the request that produced it. After changing `case_id`, a time filter or `order`, omit `page` and start again from the first page.